Creating charts on a Better Stack dashboard with the Better Stack plugin for Claude follows an order. Queries come first and are built with the query skills. Once they exist, and immediately before the charts themselves are made, the step is to load the reference on chart types, units and settings. The plugin's listing calls that reference complete, and its skill name is `chart-generation`.